**A recurring update that stays where it was created**

Elena, a nonprofit's fundraising director, plans campaigns in a Slack message with two staff members and Claude. She sets up a recurring donation summary there and expects it to appear in the all-staff channel. It shows up only in the small conversation, and asking Claude to copy it over doesn't work.

Claude Tag keeps its output inside a group DM, a Slack direct message among several people. A routine set up in a group DM posts its output in that group DM only. From a group DM, Claude also can't post, reply, or react anywhere outside it.

The group DM routine suits a summary meant for Elena and her two colleagues. For the all-staff audience, she can share the result in the channel herself, or work with Claude in a channel instead of the group DM.